**Claude Tag API at a glance: Enterprise only, beta**

The Claude Tag API lets code read and write the settings that shape Claude's work in Slack channels and workspaces, such as whether Claude is on and which model it defaults to. Only Claude Enterprise organizations have access. Its status is beta, and the beta header that goes with it is `experimental-claude-tag-2026-10-21`.